`Your Claude session has expired` appears when Claude Code can't load required organization settings because the sign-in stored on the machine is no longer valid. Retrying won't help. In the dialog, select **Sign in again**, which closes Claude Code, and then run this command in the shell:

```bash
claude auth login
```

The command works even while sessions can't start.